**Briefing: what the Quickchat AI plugin covers inside Claude**

The Claude marketplace lists a plugin named Quickchat AI, which deals with customer support AI Agents. Its listing describes three kinds of work: creating an AI Agent, watching how it performs, and improving it.

*Creating.* A user builds the customer support AI Agent from their own website. The user can then try it out by giving it a real customer question.

*Watching.* Three things can be reviewed: the AI Agent's conversations, its CSAT (a common abbreviation for customer satisfaction), and its handoffs. The listing pairs this review with triage, meaning that the user sorts out what needs a human.

*Improving.* The listing names four parts of the AI Agent that the user can improve:

1. its knowledge
2. its settings
3. its AI Actions
4. its Procedures

AI Actions and Procedures are the listing's own capitalized terms.

For the watching and the improving, the listing makes a specific claim about where the work happens: "without leaving Claude." A support lead could therefore read through the AI Agent's conversations, look at CSAT and handoffs, decide which matters a person should take, and then work on the AI Agent's knowledge or settings, all from Claude.